**Q: I heard Supermetrics' Claude connector grew 250% in total after launch. Is that right?**

Not quite, because the 250% figure is a monthly average and not a cumulative total. Anthropic's case study on Supermetrics, the marketing data company, reports that the Claude connector averaged 250% month-over-month growth in active users since its February launch. The measure is active users of the connector, not revenue or customer count. Mikael Thuneberg, Founder and co-CEO of Supermetrics, described the uptake this way: "Our Claude product has gained popularity faster than anything we've launched before."